While debugging uploads from Claude to his design-asset connector, a JavaScript developer prints the signed link that his server generates. Its query contains `x-amz-checksum-crc32=AAAAAA%3D%3D`, the same value for every file.

That value names the checksum of an empty body, not of the file that the user is sending. The link is his upload target URL, the address that an MCP server returns on Claude's first tool call so that Anthropic's servers can send the bytes there. This flow belongs to Claude's file transfers, built on the experimental File Uploads and Downloads extension (`io.modelcontextprotocol/files`), where breaking changes are expected.

The fix is to create the storage's JavaScript client with this option:

```javascript
requestChecksumCalculation: "WHEN_REQUIRED"
```

He then generates a new signed URL and checks its query again for the empty-body value.